**Q: Is there a quick checklist for deciding between sequential, parallel and evaluator-optimizer agent workflows?**

Anthropic offers four questions in its March 5, 2026 article "Common workflow patterns for AI agents—and when to use them":

1. Can a single agent handle the task effectively? If so, don't use workflows at all.
2. Does the task have clear sequential dependencies? Use a sequential workflow, which runs steps in a fixed order.
3. Can subtasks be processed independently and simultaneously, and would faster completion help? Consider a parallel workflow.
4. Does quality improve meaningfully with iterative refinement? Consider an evaluator-optimizer pattern, where one agent generates and another critiques.